Writing a bootstrap script for a brewery's tap-list writer, a developer wants a fresh laptop to end up with a saved Claude login called `taproom`. His first line tries to write a workspace ID onto that name, on a machine where no such profile exists.

That order doesn't work in the `ant` CLI, Anthropic's command-line tool for the Claude API. `ant profile set <key> <value> --profile <name>` edits config keys such as `workspace_id`, `base_url` and `organization_id` on a profile that already exists, and it never creates one. Logging in creates the profile, and edits come later:

```sh
ant auth login --profile taproom
ant profile set workspace_id wrkspc_01... --profile taproom
ant auth login --profile taproom
```

The final login matters because an edit does not rebind credentials already issued. On a new machine, passing `--workspace-id wrkspc_01...` to the first login binds the workspace directly.